# Reference: Files the data-context-extractor Skill Uses and Produces

The data-context-extractor skill in Anthropic's `anthropics/knowledge-work-plugins` repository works with two sets of files: its own templates, and the contents of the company-specific skill it has Claude generate.

| Template it uses | Purpose |
|---|---|
| `references/skill-template.md` | Template for the new `SKILL.md` |
| `references/sql-dialects.md` | Source of the appropriate SQL dialect notes |
| `references/domain-template.md` | Template for reference files |

| Generated in `[company]-data-analyst/` | Contents |
|---|---|
| `SKILL.md` | Built from the skill template |
| `references/entities.md` | Entity definitions and relationships |
| `references/metrics.md` | KPI calculations |
| `references/tables/` | One file per domain |
| `references/dashboards.json` | Optional catalog of existing dashboards |

Before generating anything, Claude interviews an analyst. On metrics it asks, "What are the 2-3 metrics people ask about most? How is each one calculated?" The skill directs attention to exact formulas (its example is ARR = monthly_revenue × 12), to the tables and columns behind each metric, and to time conventions such as calendar month or trailing 7 days.

On identifiers it asks, "What's the main identifier for a [customer/user/account]? Are there multiple IDs for the same entity?" The points to catch are legacy ID systems, UUID vs integer IDs, and the difference between primary keys and business keys.

After the files are created in the skill directory, they are packaged as a zip and handed to the user with a summary of what was captured.